**Worked example: an administrator reviews Claude Code 2.1.282 before rollout**

Priya administers Claude Code for a company with several groups of users. She goes through version 2.1.282 (September 24, 2026) one group at a time.

**Gateway users.** Her company runs the Claude apps gateway with a Postgres database and watches its `/readyz` readiness endpoint. The release added `store.readiness_grace_seconds`, which allows `/readyz` to keep reporting ready through a short Postgres outage such as a database failover. She adds it to her plan for the next failover.

**Windows and WSL developers.** Their admin policy lives in `managed-settings.json`. Under 2.1.282, an admin policy in that file or in the HKLM registry hive that was present but invalid or unreadable stopped the user-writable HKCU and WSL `/etc/claude-code` settings from applying. Priya notes that a malformed policy file would not fall back to those locations, so she validates the file before shipping it.

**Developers on a direct Anthropic API connection with telemetry off.** For exactly this combination, auto mode, the permission mode that uses a classifier, switched to the server-side classifier by default. She records the opt-out, `CLAUDE_CODE_AUTO_MODE_SERVER=0`, in the team handbook.

**Slack users.** The company is about to connect a new workspace to Claude Tag, which brings Claude into Slack. The release changed newly connected workspaces to follow the current default model, where before they kept the model that was the default at connection time.

**Cloud session users.** For GitHub questions she points people to Settings › Connectors › GitHub, where 2.1.282 began showing whether the Claude GitHub App was installed and reachable for their account, with connect, install and reconnect steps.